**New to this deployment. Where does the container image for the self-hosted Claude Managed Agents egress gateway come from on Kubernetes?**

You build and push it yourself. Run this from the top directory of the installed release's archive, with the `PLATFORM`, `REGISTRY` and `TAG` variables from your existing Kubernetes deployment:

```bash
docker buildx build --platform "$PLATFORM" -f kubernetes/egress/Dockerfile -t "$REGISTRY/cma-egress:$TAG" --push .
```

One precaution comes before the install. Where Argo CD or a similar tool manages the deployment, switch off its automated sync, since it can undo your changes and restart what you stop. Keep it off until everything is running again and the tool's source matches what you deployed.